The shell variables `input_tokens`, `output_tokens` and `stop_reason` in the snippet below hold usage and stop data from a Claude Messages API reply. Each assignment pipes the saved JSON in `$response` through `jq -r` with the matching path. The two token counts come from the `usage` object. The stop reason is the value that a tool-use loop reads.

```bash
input_tokens=$(echo "$response" | jq -r '.usage.input_tokens')
output_tokens=$(echo "$response" | jq -r '.usage.output_tokens')
stop_reason=$(echo "$response" | jq -r '.stop_reason')
```